Newcomers appear before long-standing members when the Admin API lists a Claude Enterprise organization, because `GET /v1/organizations/users` orders its results newest first. That order suits a review of recent additions. It is beside the point once the member's ID is in hand, since a direct fetch returns that one record under the same `read:members` scope:

```python
import anthropic

client = anthropic.Anthropic()

user = client.organization.users.retrieve("user_01AbCdEfGhIjKlMnOpQrSt")

print(f"email: {user.email}")
print(f"role: {user.role}")
```

In the Python SDK, that single-member fetch is `client.organization.users.retrieve`.